**`client.beta.sessions`** is the beta namespace for sessions in the Anthropic TypeScript SDK. `create` (POST /v1/sessions), `retrieve` (GET /v1/sessions/{session_id}) and `update` (POST /v1/sessions/{session_id}) each return a `BetaManagedAgentsSession`. `list` calls GET /v1/sessions and returns `BetaManagedAgentsSessionsBidirectionalPageCursor`. A session ID leads the arguments of `retrieve` and `update`, and the other two accept only parameters.

```ts
client.beta.sessions.create({ ...params })
client.beta.sessions.retrieve(sessionID, { ...params })
client.beta.sessions.update(sessionID, { ...params })
client.beta.sessions.list({ ...params })
```